**Group installation settings for a pilot (Plugins API)**

`POST /v1/organizations/plugins/{plugin_id}/installation_settings/{target}` gives one group its own installation setting when `{target}` is that group's `rbac_group_` ID. In a Claude Enterprise organization, this is how the Plugins API runs a pilot. Find the ID first with `GET /v1/organizations/rbac_groups`, then set a value such as `auto_install` for the group. As long as the organization-wide value remains `not_available`, the group's members are the only ones who get the plugin.